Ten minutes before a weekly review, the head of a customer service department remembers that the meeting will cover the team's dashboard in Duvo. He has Claude open and asks himself whether it has any way of working with that dashboard.

With the Duvo plugin, it does. Duvo's dashboards go by the name Pulse dashboards, and pulling them up is one of the purposes that the plugin's Claude marketplace listing gives for connecting a Duvo workspace. Two Pulse tools in the plugin are relevant here. The first is `answerPulseDashboardQuestion`, which, as its name says, answers a Pulse dashboard question. The second is `attachPulseDashboardConnection`, which attaches a connection to a Pulse dashboard.

Both tools belong to the plugin, so he needs Duvo added to Claude and his workspace connected.